**A timekeeping connector for law firms on Claude**

Law firms looking in the Claude marketplace for timekeeping and billing compliance will find an entry with the tagline "Timekeeping and firm intelligence." That entry belongs to PointOne. The listing describes the product as an AI-powered platform that covers both timekeeping and billing compliance, with law firms as its audience, and it presents a connector that links Claude to a signed-in user's workspace on the platform.